**Q: My scheduled task's prompt is getting long and I'd prefer to work on it in my own text editor. Does Claude Code Desktop keep it in a file somewhere?**

It does. A local scheduled task's prompt is stored in a `SKILL.md` file that you can open and edit directly:

```
~/.claude/scheduled-tasks/<task-name>/SKILL.md
```

If you've set the `CLAUDE_CONFIG_DIR` variable, the path is `scheduled-tasks/<task-name>/SKILL.md` under that directory instead. The prompt is the body of the file, below the YAML frontmatter. Your edits take effect on the task's next run. If you don't want to wait for the scheduled time, click **Run now** on the task's detail page to start it immediately.